**For a single "Remove" button on each dream in my Claude Managed Agents UI, which operation should I call: cancel or archive?**

Choose based on the dream's current `status`. Dreams (research preview) are asynchronous memory-curation jobs, and each operation targets a different stage:

| `status` | Cancel | Archive |
| --- | --- | --- |
| `pending`, `running` | Moves it to `canceled` | 400 |
| `completed`, `failed` | 400 | Works |
| `canceled` | No-op | Works |

An active dream therefore needs a cancel before it can be archived, while a finished one goes straight to archive. With the Python SDK:

```python
dream = client.beta.dreams.retrieve(dream.id)
if dream.status in ("pending", "running"):
    client.beta.dreams.cancel(dream.id)
client.beta.dreams.archive(dream.id)
```